A developer-productivity manager notices that her engineers are worn down by approval pop-ups, and that jobs spanning several code repositories stall while they wait for folder access.

Gusto, an SMB technology company, faced the same pattern. Martin Emde of its AI Dev Tools team had watched permission fatigue slow the team down, and the move to auto mode in Claude Code started as a proactive security upgrade. In auto mode, a classifier evaluates each action and blocks potentially harmful ones, so the user does not approve every command.

As of Anthropic's August 7, 2026 article, Emde had kicked off 2,425 Claude Code sessions since December, with auto mode as his daily driver. Cross-repo work that used to stall on folder-access approvals runs uninterrupted. Unattended jobs, like compiling daily notes from GitHub, Slack and Jira, run on their own.